Leaving the workspace out of the base URL is the detail to get right when a Claude Models on Google Cloud (Anthropic managed) organization requests its recorded activity from the Compliance API. Once the API is enabled, authenticate with Google Cloud credentials, take the base URL in its form without the workspace, and add `/v1/compliance/activities` to the end. The resulting address reads the Activity Feed.